One wrong calculation or one data breach can trigger serious consequences for a financial institution, and that risk shapes what is asked of any AI agent working in the sector. An agent there has to explain each decision it makes, keep sensitive data secure and understand complex regulations. This reasoning, along with the call for exceptional precision and accountability, comes from Anthropic's financial services guide to building autonomous AI agents.